A hotel chain runs a Slack channel for each property and tracks which ones have Claude set up. The integration developer's list keeps going stale, because administrators add and remove channels in claude.ai. Once, during a cleanup, someone disconnected a whole regional workspace.

Claude Tag read-only mode covers both kinds of action. It is an organization setting that limits manual changes to Claude Tag, and while it is on a person cannot set up or remove a channel in claude.ai's administrative settings. Disconnecting a Slack workspace in claude.ai is refused as well, even for an organization owner.

An owner switches on **API / Terraform read-only mode** in claude.ai. The developer should plan for intended disconnections: the Claude Tag API (beta, Claude Enterprise organizations only) has no endpoint for disconnecting a workspace, so an owner must turn the mode off first.